Priya maintains a data pipeline and wrote a small Claude Code mod to watch tool calls. One warning appeared early in the session and never came back, so she assumed the bug had gone away. It hadn't. When a mod's hook (code that runs on an event such as `tool.call`) throws, runs past its time limit, or returns a result of the wrong shape, Claude Code skips it and logs the mod, the event, and a reason:

```
first-mod: tool.call hook skipped: threw Error: boom
```

That line shows up once per event and kind of failure until the mod reloads, so later silence proves nothing. The debug log records every occurrence. Priya starts a session with `claude --debug`, counts the failures there, and fixes the error the reason names.